The finance director of a travel booking startup saw the AI bill climbing, while the product team complained that answers took too long to arrive. Their live service ran on one of the larger Claude models for a fairly narrow task. Anthropic addressed this trade-off in its July 10, 2024 announcement on fine-tuning Claude 3 Haiku in Amazon Bedrock. Fine-tuning trains a customized version of the model on a company's own examples. According to Anthropic, it reduces costs for production deployments and also returns results faster. The claim carries a condition: it applies where Claude 3 Haiku can be used in place of Sonnet or Opus. The team could check whether that held by testing and refining the custom model in the Amazon Bedrock console or API until it met their performance goals.